**Q: Is fetching a skill by ID limited to Anthropic's own API host, or can I do it from the cloud platforms as well? Does the version header change?**

It isn't limited to one host. The beta Get Skill endpoint (`GET /v1/skills/{skill_id}`) has example requests for four platforms:

- The Claude API at `api.anthropic.com`, with an API key as bearer token
- Claude Platform on AWS at `aws-external-anthropic.$AWS_REGION.api.aws`, with SigV4 signing
- Google Cloud (Anthropic managed) at `claude.googleapis.com`, with a gcloud access token
- Microsoft Foundry at `$ANTHROPIC_FOUNDRY_RESOURCE.services.ai.azure.com`, with an `api-key` header

Hosts and authentication differ, but the version header stays constant: all four examples send `anthropic-version: 2026-10-21`.